Two coverage gaps affect companies offering Enterprise Frontier Safeguards (EFS) on Claude Platform, Claude Platform on AWS, or Claude Models on Google Cloud (Anthropic managed). The short one lasts up to 2 hours, when Anthropic personnel's access might get no record, even in a new EFS workspace where the feature is on before any request. The lasting one hits workspaces already carrying traffic: requests sent shortly after activation can stay uncovered for their whole retention, unless the traffic moves to a new workspace. Both gaps concern Access Transparency, the Compliance API record of that access.